**Q: When exactly does an `agent.tool_result` event show up on Amazon Bedrock?**

It appears when the service itself ran or ended the tool call. In Managed Agents sessions on Amazon Bedrock (beta), examples include a memory tool call and a built-in tool call that was interrupted or denied.

Besides `type`, `id` and `processed_at`, the event has `content` (text, image, document or search result blocks), the boolean `is_error`, and `tool_use_id`. That last field is the id of the `agent.tool_use` event that the result belongs to.

Not every built-in tool call ends this way. A call that goes to the sandbox normally gets a `user.tool_result` event instead, so code that reads `GET /anthropic/v1/sessions/{session_id}/events` needs to handle both types. Clients can't send either one.